An estimated 95% of ATM transactions in the United States are handled by code written in a single legacy language. Critical systems in finance, airlines and government depend on it too, and the amount running in production daily comes to hundreds of billions of lines. That language is COBOL, and these figures are the ones Anthropic cites in its article on COBOL modernization to show how widely it is still used.